A hiring platform drafts job descriptions with the Claude API, and its engineer can't tell whether a higher model tier is worth including in her cost tests. The projection is borderline.

She should include it. The cost-plausibility screen, which picks the tiers for a Claude model × effort search grid, is one-sided by design: when in doubt, the tier stays.

The two possible mistakes cost different amounts. Wrongly including a tier is cheap, since the entry probe is that tier's cheapest cell (low effort) and a fail there prunes a whole column of lower tiers at that effort. Wrongly excluding one is silent. Only the on-fail extension trigger can catch it: when the top row's low cell fails and that row's passing cells price near the excluded tier, the search probes the excluded tier's low cell before stopping.